The `custom-connector` skill in the Claude for Manufacturing plugin tells Claude not to invent how a plant registers a vendor's MCP address with Claude. The table of vendor-published MCPs in `reference/known-systems.md` does not describe that step. Claude therefore offers no menu path and does not say "ask your admin to enable it." It gives the address and what the address needs, and it says that registering it as a custom connector in Claude is done by whoever manages connectors for the plant's Claude account.